**Large `max_tokens` values in the Claude SDKs**

`max_tokens` caps the thinking and text of a Claude API response together, and a large value can cause a Claude SDK to refuse the call. The SDK can reject a request that could run longer than 10 minutes without streaming. Each SDK has its own threshold for this check. To keep the large value, stream the request and use the SDK's helper to collect the final message.